During his first on-call week, Ben noticed a warning about a git certificate variable repeating once per session in the runner logs. Sessions seemed healthy, and he couldn't tell whether to page anyone.

The line answers that question itself. Ben's team runs a Claude Code self-hosted environment (public beta on Team and Enterprise plans) with Anthropic-managed git, where session git goes through Anthropic. When `GIT_SSL_CAINFO` or `GIT_SSL_NO_VERIFY` is set on a runner at v2.1.283 or later, the runner logs a `[runner:warn]` line for each session that uses Anthropic-managed git. It begins `governed git: GIT_SSL_CAINFO is set` or `governed git: GIT_SSL_NO_VERIFY is set`.

The rest of the line says what the runner did with that variable for its own git, for git inside the session, and for lifecycle hooks. It ends with whether anything needs to change, so Ben reads it through to the end before acting.